**Q: Credential or API choice: which comes first when scripting Claude administration?**

The credential. Get an Admin API key or token, which is what a program uses to manage a Claude organization, and then call the administrative API that handles the task. That might be the Admin API, the Usage and Cost Analytics API, the Analytics APIs or the Compliance API.

Who issues the key and what it reaches varies by organization type. In a Claude Console organization, only admins create Console Admin API keys, and those keys manage the whole organization. If you aren't an admin, your first step is asking one. In a Claude Enterprise organization, an Enterprise Admin API key works through the APIs that its scopes cover.